A distributor has ignored three invoices, and the in-house counsel at a brewery needs to send a formal letter insisting on payment. The `litigation-legal` plugin from Anthropic's anthropics/claude-for-legal repository handles outbound demand letters in two steps:

```
/litigation-legal:demand-intake [title]
/litigation-legal:demand-draft [slug]
```

The intake command gathers context before any drafting begins. It covers payment, breach, cease-and-desist (C&D), employment separation and preservation letters, so his payment demand fits. The draft command then writes the letter from that intake. It runs an FRE 408 (Federal Rule of Evidence 408) / privilege gate, outputs the letter as a `.docx` file and writes a post-send checklist. The letter is a draft for attorney review, and sending is one of the consequential actions the plugin gates behind explicit confirmation.